Coding and reasoning are two of the areas that Anthropic names as strengths of its latest models. For a team building a code review assistant on Claude Platform, both matter, since the tool has to read source code and reason about what that code does. The models that excel in these two areas are the current Claude models: Claude Haiku 5.5, Claude Sonnet 5.6, Claude Opus 5.6 and Claude Fable 5.2.